Two habits need review when targeting Claude 5 and later models or Claude Mythos Preview through the Claude API. One is sizing the output cap (`max_tokens`, or `maxTokens` in Java and PHP, `MaxTokens` in C# and Go) for the answer alone, when thinking also needs space in it. The other is reading the reply from a fixed index in the content list. These models think when a request leaves out the `thinking` parameter, so `thinking` blocks can come first. Selecting content blocks by their `type` handles that.